**`deployment.*` webhook event types (Claude API beta)**

Six event types with the `deployment` prefix exist in the Claude API beta webhooks: `deployment.created`, `deployment.updated`, `deployment.paused`, `deployment.unpaused`, `deployment.archived` and `deployment.deleted`. Each one's data object includes `deployment_id`, a string giving the ID of the deployment that triggered the event.

```json
{
  "type": "deployment.paused",
  "deployment_id": "<deployment id>",
  "organization_id": "<organization id>",
  "workspace_id": "<workspace id>",
  "id": "<deprecated resource id>"
}
```